A startup founder has three jobs before lunch: assemble an investor brief from scattered documents and messages, get a fix written across the company's codebase, and check what a finance term means. She wonders whether one AI tool should handle them all.

Anthropic's Claude Cowork Product Guide advises knowing when to hand work off, and it assigns each kind of job a home. Claude Cowork is best for file-and-context work across tools. Production code across a repo, meaning a code repository, should be handed off to Claude Code. For quick factual questions or conversational thinking, Claude.ai is lighter weight.

Following that split, the founder gives the investor brief to Claude Cowork, since it draws on files and context from several tools. The codebase fix goes to Claude Code, and she asks Claude.ai about the finance term.